Beta headers on Claude Platform open access to experimental features and new model capabilities ahead of their inclusion in the standard API. One example is `resumption-2026-10-08`, the header value required by Resumable Messages, a Messages API beta on select models that lets a long response pause and finish in a later request. It is sent like this:

```
anthropic-beta: resumption-2026-10-08
```